**What the advisor tool does**

*Spotted "advisor" among Claude's tools. What does it advise on, and do I have to wire up the second model call myself?*

The advisor tool pairs two models. A faster model, called the executor, does the generating, and it can consult a higher-intelligence model, called the advisor, in the middle of that generation. It fits designs where you want a fast model doing the work with a more intelligent one available to consult.

You don't write a handler for the consultation. Advisor is one of the Claude API's server tools, which run on Anthropic's infrastructure with no handler code in your application.